**Q: New admin here. People keep mentioning "connectors" for Claude Tag. What is one, exactly?**

In Claude Tag, a connector gives Claude its own credential for one of your organization's tools, so that Claude can act in that tool from Slack channels. A Datadog API key is one example, and a service account for your data warehouse is another. With the Datadog credential connected, someone in a channel where the connector applies can have Claude work in Datadog through that key.

Admins add these connectors and decide where they apply. They differ from personal connectors, which let Claude act as a particular member using that member's own claude.ai connectors.